Four Xweather products fall within the scope of a single entry in the Claude marketplace. They are the Xweather Weather API, Raster Maps, MapsGL and Webhooks. Someone who wants a Claude plugin for any of the four can find them grouped under one listing, which is named Xweather API & Maps.